**Anatomy of a Wolfram Alpha LLM API result passed to Claude**

The Claude Cookbook recipe "Using the Wolfram Alpha LLM API as a tool with Claude" (published April 3, 2024) is written in Python with the `anthropic` SDK. It gives Claude a tool named `wolfram_alpha`, which the application runs by calling Wolfram Alpha over HTTP. What comes back from a successful call is one plain-text string, divided by labels. Here is the opening of the result for the recipe's population question, with its line breaks shown:

```
Query:
"What are the 5 largest countries in the world by population?"

Input interpretation:
5 largest countries | by population
in all countries, dependencies, and territories

Result:
1 | India | 1.43 billion people | 
2 | China | 1.43 billion people | 
3 | United States | 340 million people | 
4 | Indonesia | 278 million people | 
5 | Pakistan | 241 million people | 
```

"Query:" echoes the input, "Input interpretation:" shows how Wolfram Alpha read it, and "Result:" holds the direct answer. Topic sections follow, and in this example they went well past the question: names, flags, locations, geographic properties, demographics, capital cities, economic properties, employment, the UN Human Development Index and Wikipedia page hits history.

Three of those sections were visual. Flags, locations and page hits history each appeared as a line beginning with `image:` and followed by a URL, and no image data was embedded in the string. The flags section alone also carried a line labeled "Wolfram Language code:", a snippet beginning `Dataset[EntityValue[{Entity["Country", "India"]`. The final item in the string was a link to the Wolfram|Alpha website result for the same query.